**Q: I have a custom agent in Claude Code, and I don't want it launching any sub-agent it likes. Can I limit that?**

You can. Claude Code 2.1.33 (February 6, 2026) added support for restricting which sub-agents can be spawned. The restriction goes in the agent's "tools" frontmatter, the block of fields at the top of the agent definition, and uses the `Task(agent_type)` syntax:

```yaml
---
tools: Task(agent_type)
---
```

Here `agent_type` is a placeholder, so replace it with the type of sub-agent that the agent should be able to spawn. The control lives in the existing "tools" field of the definition, and it requires 2.1.33 or a later version.